**What questions does Claude Academy's "AI's impact and your discipline" lesson want educators to ask?**

There are three, and this lesson from the teaching AI Fluency course builds its exploration around them:

1. What gets automated in your field?
2. Where does human-AI partnership add the most value?
3. How do we prepare students to manage and remain accountable for AI systems in their future careers?

The first concerns automation, the second concerns collaboration between people and AI, and the third looks ahead to students' working lives. The lesson's key takeaways return to the same trio, calling it crucial to understand automation, the value of partnership, and how to maintain accountability.